**Why does the example allowlist swap backslashes, and what else is it doing?**

Browsers read `\` as `/` in a web URL, so the example URL policy for the browser toolset (beta, in Anthropic's Python and TypeScript SDKs) converts it before parsing. The TypeScript test looks like this:

```typescript
const ALLOWED_HOSTS = ["example.com", "iana.org"];
const SCHEME_PREFIX = /^[a-z][a-z0-9+.-]*:/i;

function isAllowed(url: string): boolean {
  if (url.toLowerCase() === "about:blank") {
    return true;
  }
  const withScheme = SCHEME_PREFIX.test(url) ? url : `https://${url}`;
  const parsed = URL.parse(withScheme.replaceAll("\\", "/"));
  const host = parsed?.hostname ?? "";
  const listed = ALLOWED_HOSTS.some((name) => host === name || host.endsWith(`.${name}`));
  return (parsed?.protocol === "http:" || parsed?.protocol === "https:") && listed;
}
```

It allows `about:blank`, adds `https://` when no scheme prefix is present, and parses with `URL.parse` (`urlsplit` in Python). Only `http` or `https` URLs pass, and the host must equal an allowed host or end with `.` plus that host. This is an example and isn't production grade.